`TaskBudget` is the Python Agent SDK type for an API-side task budget measured in tokens. It is used with the `task_budget` field of `ClaudeAgentOptions`. The type is a `TypedDict` with a single integer field, `total`, which is the total token budget for the task. Being a `TypedDict`, it is passed as a plain dict.

```python
class TaskBudget(TypedDict):
    total: int
```